**List Workspace Rate Limits (Claude API)**

List Workspace Rate Limits is an endpoint in the organization part of the Claude API. It lists the rate limits of a single workspace. The request uses the GET method, and the workspace is identified by the `workspace_id` segment of the path:

```
GET /v1/organizations/workspaces/{workspace_id}/rate_limits
```

Changing a workspace's overrides is the job of a separate endpoint, Set Workspace Rate Limits, which uses POST and adds a `rate_limit_id` to the path.